When a designed binder must avoid a close homologue of its target, that homologue can be provided as a counter-target, and candidates are then refolded against the two proteins. A team may also know which surface is biologically important, which epitopes its current molecules already occupy, what length or composition its expression system tolerates, and whether the product will be a bare binder, an Fc fusion or a tracer. A few sentences in the prompt pass that on to Claude. Both inputs are optional in Anthropic's Binder Gauntlet skill.